**I can't find `preferredDisplayMode` in the MCP Apps SDK types. It's part of the spec, right? I'd like it to work in every host.**

No, it isn't in the spec. `preferredDisplayMode` is an extension to `_meta.ui`, and it's part of neither the MCP Apps specification nor the SDK's types, which is why your search came up empty. Don't expect hosts other than Claude to read it.

In Claude, a server sets the field to `fullscreen` to ask for the app's view (a rendered instance of its UI) to open in the side panel without a click. You declare it in `_meta.ui` on the content item of the view's `ui://` resource in the `resources/read` result. The place where you declare it can change.